**Q: Claude wrote my contract review as a doc. Can the deal owner already see it, or do I need to export it and email it around?**

Neither. With Claude Docs, you can share the review and edit it with your team directly in Claude, and other people can't open the doc until you share it. Click **Share** and give edit access to people such as the deal owner. To ask you a question, they can select text, click **Comment**, uncheck **Send to Claude**, and post it. When the review needs a change, reply in that thread with **Send to Claude** checked and say what to change. Claude can then make the edit in the doc.